**Is Salesforce in Claude still some kind of preview? And which plans get it?**

It has reached general availability. A changelog entry on claude.com, titled "Salesforce in Claude is now generally available," announced the release and named two plans: Claude Team and Claude Enterprise. Salesforce in Claude is a plugin for Claude, and the changelog filed it under the Plugins feature and the Sales department. The account types listed on that entry are the same two, Team and Enterprise, so an organization on either of those plans is the audience for the release.